All day long, a driving school's booking assistant resends identical tool definitions: lesson slots, instructor lookup and a calendar reached over MCP. The developer wants the prompt cache to have a marker right at the tool list and is unsure which entries may hold one.

On the Claude API, adding `cache_control` to a tool sets a prompt-cache breakpoint at that tool's definition:

```json
"cache_control": { "type": "ephemeral" }
```

The property is available on all tools. That includes user-defined tools, the wait tool `wait_20261101`, and `mcp_toolset`, the MCP connector entry that needs a beta header such as `mcp-client-2026-11-21`, depending on what the platform accepts. On the computer use and browser use toolsets it goes on the entry itself.

There is one condition: a tool that sets `defer_loading: true` can't also carry `cache_control`, so the school should choose a non-deferred tool.